To lower bandwidth, a reseller's relay service recompresses images in every request it forwards to the Claude API, including images from earlier turns that had previously gone through unchanged. One customer, who runs a plant-identification app on Claude Opus 5.5, sees intermittent 400 errors. The customer's logs show a history that was never edited.

When other people's requests pass through a library, proxy, or gateway, its rewrites change their conversation history, and they might not be able to see or fix those changes. This matters on models with preserved thinking, such as Claude Opus 5.5: altering the system prompt, tools, or an earlier message can make the thinking after it invalid, and the request then fails the prefix check. Re-encoding something already sent is one such alteration.

Downscaling is safe before an image is first sent. The relay should leave already-sent content as it was.